**Q: About to email someone about MCP tunnels for claude.ai. Who gets the email, and what goes in it?**

Send it to your Anthropic account team, and include your organization ID. You can copy the ID from **Organization settings > Organization and access** at `https://claude.ai/admin-settings/organization`.

That request is the only way to obtain Claude Enterprise MCP tunnels, which connect private Model Context Protocol (MCP) servers to claude.ai. Anthropic switches the feature on one organization at a time, and nobody in your organization can enable it in claude.ai. Check two conditions before writing: the organization must be on the Enterprise plan, and some compliance configurations, such as the HIPAA configuration, rule tunnels out.